In Anthropic's ticket routing guide, Claude is applied to customer support tickets: classifying them and routing them, at scale. The guide's content is best practices for that work. It belongs to a set of in-depth production guides for common Claude use cases, alongside guides on customer support agents, content moderation, legal summarization, and commerce agents.